For real-time scanning of a project's dependencies from within Claude, the Claude marketplace carries a plugin built on the Model Context Protocol, usually shortened to MCP. A dependency here means a package that a codebase pulls in from elsewhere. The plugin is called Socket, it is described as an MCP server for scanning dependencies, and its page is claude.com/marketplace/plugins/socket.